`./agents/teardown.sh` is the teardown script for the road trip planner, a Claude Managed Agents example app, in its anthropics/claude-quickstarts version. In the earlier version from anthropics/claude-cookbooks, setup and teardown were npm commands, `npm run setup` and `npm run teardown`. Both of those commands are gone after the move, so teardown in the current app is run like this:

```
./agents/teardown.sh
```